A teammate clones a repository, starts Claude Code and finds that the team's `ask` rule for `Bash(git push *)` and its `deny` rule for `Read(./.env)` already work, yet the `allow` rule for `Bash(npm run *)` has no effect. Folder trust explains the difference. Ask and deny rules in a committed `.claude/settings.json` hold in all sessions, trusted or untrusted. Allow rules, along with `extraKnownMarketplaces` entries, start working once that person trusts the repository folder itself, and trust given only to a parent folder doesn't count.